**Validating Zoom SDK and API names before release**

A name used in a Zoom SDK or API can differ from one version to another, so an integration should have its names checked against the docs or raw docs before it is released. This caution applies to Zoom Contact Center web work and comes from the Contact Center Web 5-Minute Preflight Runbook, a checklist in the partner-built Zoom plugin for Claude that is published in Anthropic's knowledge-work-plugins repository on GitHub.